The security center in Claude Enterprise is a page in Organization settings, announced in beta on November 5, 2026. It compares an organization's Claude security settings for chat, Cowork, and Claude Code with the configuration Anthropic recommends. Each control appears with its current value, the recommended value where there is one, and a link to the setting where it can be changed. The page also shows which settings are new or recently changed.